Jonas maintains a script that adds bot identities to his company's Anthropic organization. One run fails with HTTP 403, and his log keeps only the status number, which leaves him guessing.

The script calls Create Service Account in the Claude API (`POST /v1/organizations/service_accounts`), and this endpoint has one specific error code listed for it: `sandbox_egress_restricted`, which comes with HTTP status 403. The code is found in the response body, as the value of `error.details.error_code`. Jonas should parse the body and log that path along with the status, then compare the value with `sandbox_egress_restricted`.

His handler should not treat this as the only possible failure. Like any method, Create Service Account can also return the general HTTP errors, and a duplicate `name` produces a 409.